ABC Legal's Claude Managed Agents reach other systems through MCP wiring and credential vaults. According to Anthropic's August 17, 2026 story, they connect to ABC Legal's own platform, which has over 100 tools available, to Metabase for reporting, to Slack for human-in-the-loop interaction and to Atlassian for project management. Recurring agents run on cron schedules through Bitbucket Pipelines, which already handles repo access, secrets and billing.